**Advice column: my agent tidies up after itself**

*Our agent runs on Claude Managed Agents in a cloud sandbox with `limited` networking, and `api.anthropic.com` is an allowed host. It uses a mounted memory store during the job. At the end, a cleanup script in the sandbox deletes an old memory store, saves a refreshed vault credential, and updates a deployment, all through the Claude API with our own organization's key. Since the key is ours, are we safe?*

Owning the key is not enough. In this beta product, the Claude API rejects some calls from limited sandboxes whichever organization the key belongs to, and deleting a memory store is one of them. It fails with a key from the organization that runs the session, and it fails with anyone else's.

The rest of your cleanup script needs attention as well. Saving vault credentials from sandbox code is among the activities that the restrictions affect, and so is creating or updating deployments, agents, sessions, or environments. Changing a memory store by API call is in the same group. Check each call against Anthropic's list of calls that fail from limited sandboxes, and move the affected ones out of the sandbox.

Your mounted store is a different matter. The restrictions on memory stores apply to Claude API calls and nothing else, so the mount keeps working. Only the delete request, which goes through the API, has to find a new home.

If the script still passes, keep in mind that some errors reach sandboxes in stages.